**Q: Are Claude API limits applied per organization or per workspace?**

There are two layers. The Claude API enforces service-configured limits, meaning the ones that the service sets for you, at the organization level. In addition, your organization can set user-configurable limits for its own workspaces.

Suppose two teams in your company each work in a separate workspace. The service-configured limits belong to the organization that contains both workspaces. If you want to restrain one team's usage specifically, you can add a limit to that team's workspace yourself. Workspace limits are an optional extra control, and the organization-level limits are enforced whether or not you set any.